**Q: Turned on Everywhere for a Claude Tag bundle. Can I keep it to just my staging self-hosted environment?**

You can't. While a bundle's **Everywhere** switch is on, there is no way to limit that bundle to the sessions of one self-hosted environment. The switch sits under **Where it applies** on the bundle's page in **Organization settings > Claude Tag**, and it extends the bundle (a named set of access such as connectors and allowed domains) beyond Claude Tag sessions in Slack to other cloud sessions, such as those started at claude.ai/code. Cloud sessions in Anthropic-hosted environments get it too. This is one of the bundle limits to review before you move Claude Code sessions behind the self-hosted Agent Proxy, which is in public beta.